Some OpenTelemetry backends use tokens that rotate, so the headers on Claude Code's exports need to be regenerated. For exports over `http/protobuf` or `http/json`, Claude Code can call a command you supply, once when it starts and again at intervals. The command must write to stdout a JSON object whose header values are strings. The settings key that names this command is `otelHeadersHelper`:

```json
{
  "otelHeadersHelper": "/bin/generate_otel_headers.sh"
}
```